Overnight, a museum's digitization script submitted a large job of artifact descriptions through the Batch API. In the morning the developer opens the Claude Console and sees nothing resembling it, though the script's log kept the response headers.

Message batches, like files and skills, are scoped to a workspace, a division of the organization's Claude API usage. The logged `anthropic-workspace-id` header identifies the workspace that the request ran in, and two steps lead from that ID to the request's resources:

1. Open the Workspaces page in the Claude Console (`platform.claude.com/settings/workspaces`) and look up the name that goes with the ID. The page has an **ID** column and lists the default workspace too.
2. Select that name in the workspace picker on a page such as Files (`platform.claude.com/files`).

These steps serve for sessions, files, message batches, and skills alike.